**Our agent runs on Claude Sonnet 4.6, and I'm adding a flag that reverts it from adaptive thinking to the old budget setup. I figured it could flip at any point in a conversation. Does the timing matter?**

It does matter: make the switch between turns. On Claude Opus 4.6 and Claude Sonnet 4.6, a rollback in the Claude API means replacing `thinking={"type": "adaptive"}` with extended thinking, the fixed-budget mode, written in the Python SDK as `thinking={"type": "enabled", "budget_tokens": 10000}`. Have your code read the flag once an assistant turn has finished and before the next one begins, so that the restored `budget_tokens` value takes effect at a turn boundary. Expect the request right after the switch to miss the prompt cache.